**I tried `page=2` when listing deployments on the Claude API, like I do with other services. How does paging really work here?**

The `page` query parameter of `GET /v1/deployments` (Managed Agents beta) expects an opaque cursor, meaning a token you pass along unchanged, and not a page number. Every response has two top-level fields: `data`, an array of `BetaManagedAgentsDeployment` objects, and `next_page`, the cursor for the following page. Copy `next_page` into `page` on your next call:

```bash
curl "https://api.anthropic.com/v1/deployments?page=$NEXT_PAGE" \
    -H 'anthropic-version: 2026-10-21' \
    -H 'anthropic-beta: managed-agents-2026-04-01' \
    -H "Authorization: Bearer $ANTHROPIC_API_KEY"
```

Here `$NEXT_PAGE` holds the URL-encoded cursor. Stop looping once `next_page` is null, which signals that no results remain.